**Briefing: connector pulls in Claude for Manufacturing's data-consolidate skill**

*Subject.* Step 3 of `data-consolidate`, a skill in the Claude for Manufacturing plugin, pulls live data from the plant's ERP (NetSuite or Infor M3) and from any live CMMS connector, the maintenance system that holds assets and maintenance work orders.

*Date range.* The pull uses the same window as the file exports. The skill sorts keys that fail to match into eight mismatch classes, and it warns that a pull wider than the files cover produces Class 7 mismatches out of nothing.

*NetSuite.* Customers configure NetSuite heavily, so field names differ from one account to another. For that reason Claude is told never to hard-fail when a custom field is missing. It falls back and reports what could not be read.

*Infor M3.* According to the skill, an M3 search stops at about 30 rows and gives no notice that it has stopped. The remedy, detailed in the plugin's `shared/erp-connectors.md`, is to pull in slices until one slice returns fewer rows.

*Plant scope.* Every pull is limited by the `### ERP scope` entry in the plant's profile, which covers this plant's subsidiary, locations and parts. If no scope has been set, the skill lists *scope not set* as a gap and asks the user directly: "Which of these items are your plant's parts?" It accompanies the question with what a candidate filter would catch, for example "10 of 515 items start `PN-`". Two things are ruled out while the question is open: choosing a filter silently, and replying to "how many parts" with a single figure.